Suppose Claude searches the web for a very obscure phrase through the Messages API and no page matches. A developer looking for a "no results" error code will not find one, because the web search tool does not report this outcome as an error. The search succeeded, so no `web_search_tool_result_error` object is returned. The case is recognized by a `web_search_tool_result` block whose `content` is an empty list.

```json
"content": []
```